# Worked example: two people upgrade to Claude Pro on Android

Maya and Tomás both use Claude for Android and want the Claude Pro plan. Each can subscribe within the app through an in-app purchase, but their screens differ along the way.

**Reaching Settings.** At the bottom of her side menu, Maya sees her photo. Tomás sees a gear in the same place. Both tap what they see and arrive in Settings, because the entry point can be shown as a gear, a photo, or the user's initials.

**Maya's route.** Her Settings screen has a card titled "Want more Claude?" She taps "Upgrade" on the card and then taps "Pro." The app offers monthly or annual billing. She selects annual, taps "Get Pro plan," and moves on to the payment instructions.

**Tomás's route.** His Settings screen shows a card titled "Claude Pro" instead. He taps the button on it that starts with "Get Pro plan" and goes straight to the payment instructions, without the step in which Maya picked her billing period.

| Card shown in Settings | What to tap | Separate step to choose monthly or annual billing |
|---|---|---|
| "Want more Claude?" | "Upgrade," then "Pro," then a billing option, then "Get Pro plan" | Yes |
| "Claude Pro" | The button that starts with "Get Pro plan" | No, the step is skipped |

The card that appears in Settings of Claude for Android determines which row applies.